To redirect Claude Fable 5.2 in the middle of a conversation, add the new instructions instead of editing old content. Altering the `system` prompt, the `tools`, or a past message of a stored conversation can fail the prefix check, and the request then gets a 400 error. Put the updated instructions in the newest turn instead. An alternative is to append a system message to the conversation, which works only where the feature called mid-conversation system messages is available.